Allowing `null` on a required property is the recommended way to model possibly absent data in a Claude structured outputs schema. It covers two risks on supported models such as `claude-opus-5-6`. Without `null` as an option, Claude might make up a value that the input lacks. Making the property optional has its own problem, since Claude might skip it even when the input does contain a value.